**`--force-conflicts` for a replica-count conflict**

`--force-conflicts` gets a Helm command for self-hosted Claude Managed Agents on Kubernetes past a conflict on `.spec.replicas`, the field for the number of replicas. Helm raises that conflict because the latest change to the replica count came from something other than Helm. Read the reported conflict before using the flag. The fix applies when `.spec.replicas` is the sole field listed, and it consists of repeating the same command with `--force-conflicts` added.